Dana, a corporate development manager, received a tidy research memo from Claude about a drug developer and nearly forwarded it. Then she noticed the quarterly report and the trial protocol still sitting in her downloads, never attached.

A filing missing from a due-diligence upload doesn't announce itself. Without the trial protocol, the memo's trial-design analysis has nothing behind it. Without the 10-Q, nothing can contradict the guidance in the 10-K. Cross-document findings surface only when the documents are in context at the same time. In a worked example with Claude Opus 5.5, a likely extra safety study came to light only because an FDA request in the 10-K could be set against an unexplained $45M rise in R&D guidance in the 10-Q.

Dana's fix is to attach all five documents (10-K, 10-Q, proxy, trial protocol, patent filings) in one message before sending the prompt.